**For a quarterly review I planned two exports: one for Claude Tag API changes, one for edits people made in the web app. Is that the right split?**

You can drop the second export. When someone changes Claude Tag, the Activity Feed gets the same events whether the change came through the Claude Tag API or was made in claude.ai, so one query of the feed returns changes from both places. A few changes don't follow this rule, and replacing a secret is one of them, so give those separate attention in your review. The Claude Tag API is in beta, and only Claude Enterprise organizations have access to it.